Before minting a Claude API access token for a workload's JWT, Anthropic needs answers to three questions. Does the JWT meet the required conditions? Which service account should it act as? What OAuth `scope` does the token carry, and what is its `token_lifetime_seconds`? One Workload Identity Federation resource holds all of these answers: the federation rule, whose IDs look like `fdrl_...`. The answers correspond to its match, target, and authorization parts, in that order.